`context.report_progress()` is the method that a tool function in the Python SDK for the Model Context Protocol (MCP) uses to update the client on its progress. It belongs to the `Context` argument that tool functions receive automatically, and it takes a current value followed by a total value. This awaited call reports 20 out of a total of 100:

```python
await context.report_progress(20, 100)
```

A tool can call it again later with a higher current value as more of the work is completed.